A retry cap is a limit that your Claude API tool loop places on how often a failing client tool gets attempted again. The tool loop is the code that runs each `tool_use` block, returns `tool_result` blocks, and repeats while `stop_reason` is `tool_use`. It needs the cap because an error result doesn't necessarily end the attempts. After reading a `tool_result` with `is_error: true`, Claude might answer with a fresh `tool_use` block for the same tool, and your loop would then run it once more.